To create an Apple TV or Apple Vision Pro simulator for use with Claude Code Desktop, go to Xcode's tooling, and pick the location by Xcode version. Xcode 27 uses Device Hub, while Xcode 26 and earlier use **Window > Devices and Simulators**. This step can't be done from the iOS Simulator pane, the macOS public beta feature that shows your running app beside the conversation, because the pane's **Add simulator…** item is restricted to iOS simulators.